**Q: Is the Zoom Virtual Agent method for campaigns really spelled with a capital C? It looks odd next to the rest.**

Yes, that is how the virtual-agent skill in the Zoom plugin for Claude lists it among the web methods:

```
ChangeCampaign(id, channel?)
```

Its name begins with a capital C, unlike the other seven listed methods, which start in lowercase: `close()`, `endChat()`, `hide()`, `show()`, `updateUserContext()`, `waitForInit()` and `waitForReady()`. `ChangeCampaign` takes an `id` as its first argument and an optional `channel` as its second; the question mark in `channel?` marks that argument as optional. It is also the only method in the skill's web list that is shown with arguments.